**We track how fast vendors adopt new models. Is it true Zoom had Claude 3.5 Sonnet deployed within a couple of weeks of launch?**

Yes. Zoom deployed Claude 3.5 Sonnet within two weeks of its release, according to Anthropic's case study on the company. The case study says this quick adoption maintained a secure foundation for Zoom AI Companion, Zoom's AI assistant, and put Zoom's customers among the first to benefit from the model's capabilities. It also reports the same pace as a broader outcome: Zoom integrated new AI models rapidly, with features enhanced within two weeks of new model releases.